# The ComponentManager in the email agent demo

The email agent in anthropics/claude-agent-sdk-demos, a TypeScript demo of the Claude Agent SDK, comes with a UI State and Components Specification that separates stored data from the React components that display it in chat. The class specified to look after those components is `ComponentManager`, and its six methods fall into two groups.

The first group concerns templates. A template (`ComponentTemplate`) is the configuration a component file exports. Authors keep these files, with a `.tsx` extension, in `agent/custom_scripts/components/`; `task-kanban.tsx`, `spending-chart.tsx` and `package-timeline.tsx` are examples. Dynamically loaded components have their own location, `client/components/custom/`. Calling `loadAllComponents()` loads every template and resolves to a `ComponentTemplate[]`. For hot reloading when files change, `watchComponents(onChange)` takes a callback that is handed the list of templates.

The second group concerns instances. A `ComponentInstance` describes one rendering of a template and consists of three strings: `instanceId` is unique to that render, `componentId` is the ID of the template, and `stateId` picks the UI state instance to bind to. `registerInstance` records such an instance in chat. `getComponentData` looks one up by its instance ID and returns its state together with its config. `handleLifecycleEvent` processes component lifecycle events, and `pruneOldInstances` clears out old instances.

```typescript
class ComponentManager {
  loadAllComponents(): Promise<ComponentTemplate[]>;
  watchComponents(onChange: (components: ComponentTemplate[]) => void): void;
  registerInstance(instance: ComponentInstance): void;
  getComponentData(instanceId: string): Promise<ComponentData>;
  handleLifecycleEvent(event: LifecycleEvent): Promise<void>;
  pruneOldInstances(): void;
}
```

Three of the methods return promises: loading templates, fetching component data and handling lifecycle events. Watching, registering and pruning return `void` directly.